A mismatch between what an Agent Skill's description promises and what its scripts output is caught by running those scripts in a sandbox before deployment. The check matters because `*.py`, `*.sh` and `*.js` files get full environment access when they run, which earns them a High concern rating. It follows a complete read of `SKILL.md`, each markdown file referenced, and every bundled script or resource. In the enterprise review checklist these steps are named "Read all Skill directory content" and "Verify script behavior matches stated purpose."